`tres-rollup-rules` is a skill in the TRES Finance plugin for Claude Code that discovers rollup rules from data. It aggregates sub-transactions by (wallet, asset, platform, direction), drills into the filters that discriminate among them, and validates each candidate rule against real transactions through the `tres-rollup-review` gate. The user then sees an HTML report and a numbered proposal table, and the skill creates the rules that are approved, open-ended by default. Listing and deleting rollup rules through the TRES MCP GraphQL API is also part of the skill.